**Changing the look and behavior of Claude Code**

Adding a pane next to the conversation is one example of altering Claude Code's own appearance and behavior. Changes of this sort are built from event handlers, which you can write in either TypeScript or JavaScript, and they come in the form of a plugin. A plugin made this way, to reshape how Claude Code looks and acts, is called a mod.